**How do I give my developers a "make me a new box" button in Claude Desktop?**

*We have an internal CLI that spins up dev VMs. I'd like people to run it from Claude Desktop and land in an SSH session without copying hostnames around. Possible?*

Yes, through the `sshHostCommands` settings key. Add an entry and set its `command` field to your program plus the arguments that create the machine and print its host. An entry named `Dev box` shows up as **Create Dev box** in the environment selector. Selecting it makes Claude Desktop run the command on the user's computer, save an SSH connection to the printed host, and connect. Desktop never stops or deletes these machines, so each one keeps running, and can keep costing money, until someone deletes it with your tool.